**Q: I'd rather write my MCP server in Python. What will I find in the mcp-builder skill's guide for that?**

Anthropic's mcp-builder skill, in the anthropics/skills GitHub repository, includes a Python Implementation Guide for MCP (Model Context Protocol) servers. The skill describes it as a complete Python/FastMCP guide, and it covers:

- server initialization patterns
- Pydantic model examples
- tool registration with `@mcp.tool`
- complete working examples
- a quality checklist

Pydantic appears because it is the library the skill specifies for tool input schemas in Python. The guide is one of the language-specific implementation guides, which the skill says to load during Phase 2 (Implementation).